`usage`, the object of token counts on a Claude API dream, can keep changing after a Cancel a Dream request (`POST /v1/dreams/{dream_id}/cancel`) returns. The numbers in the cancel response may therefore not be final. A dream is an asynchronous job in the research-preview Dreams API that reads a memory store and past sessions and writes a reorganized version of the store.